The owner of a pet supply store wants to know what a growth check measures, and what happens to the parts he has no numbers for.

The growth-pulse skill in Anthropic's Small Business plugin computes five views and gives each a status using cutoffs in `reference/thresholds.md`:

1. **Channel trend:** revenue by channel this period versus last, and versus the same period last year where available.
2. **Funnel conversion:** leads in, qualified, opportunities and won, with the conversion rate between steps and the biggest drop-off.
3. **Campaign return:** spend versus attributed revenue per campaign, and cost per lead.
4. **Product performance:** top three and bottom three by revenue and by growth rate.
5. **Customer sentiment:** recent review scores, review themes, disputes and churn signals.

If he has no campaign data, that view is marked "n/a" and named in the appendix. It does not silently vanish.